**Reading past the status on a 403**

Yusuf is a platform engineer whose automation turns down requests for higher spending caps. One call fails with HTTP 403, and his logs hold only the status number, which gives him little to go on.

Deny Spend Limit Increase Request, in the Claude API's beta organization API, can return a specific error code, `sandbox_egress_restricted`, with HTTP status 403. The code is found in the response body as the value of `error.details.error_code`. The endpoint, POST `/v1/organizations/spend_limit_increase_requests/{spend_limit_increase_request_id}/deny`, can also return the general HTTP errors that any method of the API may return.

Yusuf should have his handler parse the body and log `error.details.error_code` next to the status. Comparing that value with `sandbox_egress_restricted` shows whether this is the error he received.